**Q: New to MCP here. Who is responsible for asking the user's permission and deciding what connects to what?**

That job belongs to the host. In the Model Context Protocol (MCP) architecture, the host process works as both container and coordinator. It creates the client instances and manages them, and it controls their connection permissions and their lifecycle.

On the security side, the host enforces security policies and consent requirements, and user authorization decisions are handled there too. It has two further duties: it coordinates the integration with the AI model (the LLM), and it aggregates the context that arrives through its different clients. So when you ask where consent and permissions live in MCP, the answer is the host process.